# Forum thread: "Five workspaces, forty client companies. How many user profiles?"

**Question.** We call the Claude API from five workspaces in one organization and serve forty client companies, each with dozens of employees. We also run internal evaluations. How many user profiles should we create, and where do they live?

**Accepted answer.** Forty. A user profile on Claude Platform represents one end customer, and each client company is one end customer however many people it has. Put the company's profile ID on every request you make for any of its employees. Your internal evaluations are your own usage and need no profile.

The number of workspaces doesn't enter the count. Profiles belong to the organization as a whole, so you never create one for a workspace, and the same ID works whichever of your five workspaces a request goes through. There is one exception: a workspace that has a different user profile attached to it. That attachment is fixed, and you can't swap it for another profile or take it off.

Create the profiles in the organization that serves your end customers. Whether your evaluations should run in a separate organization is a question for your account team, or for Anthropic support if you have no account team. If you reach Claude through a cloud platform, that platform determines which organization holds the profiles and how you send their IDs, so read its guidance before creating the first one.

**Follow-up from the asker.** What do we gain from sending the ID everywhere?

**Reply.** Anthropic can tell each client's traffic apart from the other thirty-nine and from your own. A safety restriction or ban can then land on one client's profile instead of on your entire organization.